So that it does not publish its list of routes, the Claude Tag gateway sample disables the documentation routes that FastAPI provides. The sample, found at anthropics/claude-tag-wif-gateway-sample on GitHub, lists this among its security properties. The routes switched off are the interactive documentation and OpenAPI ones: `/docs`, `/redoc` and `/openapi.json`.